**We run Claude through Vertex AI and Microsoft Foundry. Where do our customer profiles live?**

*Hi all. Our product calls Claude on Vertex AI for some customers and on Foundry for others. We'd like each request tied to the customer it's for, but neither platform lets us register customers. Where are we supposed to do it?*

Register them in a Claude API organization. User profiles, the per-customer records behind end-customer attribution, are created there even when the requests themselves go through Amazon Bedrock, Vertex AI or Microsoft Foundry, since those platforms lack the `/v1/user_profiles` endpoints.

A second option exists for Bedrock and Vertex AI: an organization on Claude Platform on AWS also works. That option covers those two platforms, so for your Foundry traffic use a Claude API organization. Foundry attribution is also limited to deployments hosted on Anthropic.